**Draft and In review (MCP connectors, Claude directory)**

**Draft**, on an MCP connector in the Claude directory's developer portal, means that nothing has been sent to Anthropic yet and the developer acts next. A draft can still carry a note from Anthropic if it was sent back and saved again. **In review** means that Anthropic is checking the listing, and a reviewer who needs anything emails the submission's primary contact.